A nightly Claude Managed Agents (beta) scheduled deployment that stays paused for three nights does not make up those three runs when it resumes. Missed triggers are never backfilled, so the first scheduled session comes at the next occurrence of the cron expression. Resuming also clears the deployment's `paused_reason`. The operation that does this is unpause: `POST /v1/deployments/{deployment_id}/unpause`, or in the Python SDK:

```python
client.beta.deployments.unpause(deployment.id)
```